**Q: Slightly nervous question from a grad student. I chat with Claude a lot on my Claude for Education account and upload drafts too. Could my university ever get hold of any of that?**

It could, though the capability is off by default. The Primary Owner, who is designated by your university's organization to manage Claude for Education accounts and their data, is able to request access to user data through data exports. Such an export may contain your conversations with Claude, the files you uploaded, and your usage patterns, so both your chats and your drafts fall within what it may include. Primary Owner Data Exports start out disabled on Claude for Education. To use them, the Primary Owner must first contact Anthropic support to request and enable access.